**`400` responses in the gateway log after a Claude Code update**

When an LLM gateway starts logging `400` responses once developers have updated Claude Code, the gateway has likely fallen behind what the new release sends. Administrators guard against this by trying new releases against the gateway ahead of distribution, and by having the gateway pass request bodies and `anthropic-*` headers through verbatim. The underlying change is that Claude Code releases introduce new request body fields and new `anthropic-beta` values.